**Q: I'm new to the data world. What problem was Matillion trying to solve with Maia, and wouldn't generative AI be easing data teams' workload anyway?**

Matillion built Maia, its Claude-powered AI assistant, because data engineering had become a bottleneck. Executives requesting dashboards and analysts needing new data sources often wait weeks or months, even for simple requests stuck in backlogs. Anthropic's Matillion case study said that generative AI adoption was increasing this load on already stretched teams. Those teams must build the pipelines that feed AI processes while also handling the flood of data that those systems generate. Matillion concluded that traditional approaches couldn't scale to the demand for creating and maintaining pipelines.